**Working directory as the target for staged inputs**

The working directory is the destination for session-specific files in a Claude Managed Agents (beta) self-hosted sandbox. A Python SDK worker, for instance, can set it to `/workspace`:

```python
worker = EnvironmentWorker(client, workdir="/workspace")
```

Here `client` is an `AsyncAnthropic` client and `EnvironmentWorker` comes from `anthropic.lib.environments`. Location is half of the rule, and timing is the other half. The spawn script or `--on-work` handler should have the files in that directory before any tool in the session runs.